Priya teaches cooking classes over Zoom and has hired a freelance developer to build a small app in which every student in the meeting ticks off recipe steps together. The developer has never built for Zoom and would like Claude to steer him toward the right material before he reads the whole documentation tree.

Anthropic's knowledge-work-plugins GitHub repository contains a Zoom plugin under `partner-built/zoom-plugin`. It is a Claude plugin for planning, building and debugging Zoom integrations, and it is installed as a local Claude plugin from that directory. Among its skills is `zoom-apps-sdk`, which includes an example guide on Collaborate mode, the Zoom Apps feature for sharing app state in real time across all meeting participants. The guide sits at `skills/zoom-apps-sdk/examples/collaborate-mode.md` and covers starting the mode, three ways to synchronize state, and a shared counter example.